`ZoomVideoSdkEventListener` and the `EventType` constants are the two pieces through which the event channel of the Zoom Video SDK Flutter wrapper operates. The event channel is one of the four layers that the partner-built Zoom plugin's video-sdk skill assigns to the wrapper on its SDK Architecture Pattern page, found in Anthropic's knowledge-work-plugins repository on GitHub.